**Q: We run SolidWorks with no connector. I assume that knocks out every design-related skill in Claude for Manufacturing, trade studies included?**

That overstates it: `trade-study-report` is unaffected by a missing CAD connection. The dependency is on having Autodesk Fusion live or a custom CAD connector live, and two skills in the Claude for Manufacturing plugin feel its absence.

`design-space-explore` cannot generate variants without one of those connections. It names exactly what is needed, quoting the `custom-connector` skill's `reference/known-systems.md`. `rfq-to-quote` skips its design step, and its hours fall back down the ladder, with a label saying so. Trade study reports carry on either way.